**Which waits cost runtime**

Waiting isn't always free in a Claude Managed Agents (beta) session that uses async tools, the mode where the agent calls tools from scripts it writes. Time spent waiting on one of those scripts counts, and so does time waiting on a server-run call. Time spent waiting for your client's answer stops counting after all other work has ended and the session has gone idle. The deciding factor is the status: session runtime accrues during `running`.